**Q: I run a web team and I'm new to this. Where would my people actually tell Netomi's ADX Studio what we want the site to achieve?**

They would work in Cortex, the Claude-powered interface inside ADX Studio, which is Netomi's product for adapting a whole website to each customer. Your team describes its business objectives in natural language, and Claude reasons through those objectives against the brand's products, its policies and its competing priorities. Before anything goes live, the team can simulate how the experience would unfold for customers in different circumstances. Puneet Mehta, Netomi's Founder and CEO, described this workflow in Anthropic's customer story on the company.